**Is the web console on a self-hosted Claude Managed Agents server opt-in? If it's on, will switching it off interrupt our running integrations?**

It isn't opt-in: the server serves the console by default. To turn it off, add `serve: false` to the `console` section of the settings file, and add that section if the file doesn't have one:

```yaml
console:
  serve: false
```

Then restart your servers. After the restart, the server no longer serves the console webpage. The setting affects the console, not the API: agents and sessions keep working through the API once the console is off.